**Stalled in one Slack channel only**

An engineering manager named Raj noticed that Claude Code sessions in his team's release channel on Slack had stopped working. Finance assured him the company still had money left for the month. The session reported:

```text
You've hit your channel's monthly spend limit · an org owner or channel manager can raise it in the channel's Claude settings
```

Both things can be true. In Claude Code's spend limit messages, `channel's monthly spend limit` is the budget of the one Slack channel the session runs in. The organization may still have budget outside that channel.

To continue there, Raj asks an org owner or the channel's manager to raise the channel's limit on claude.ai, in the channel's Claude settings. An organization-wide cap would be worded differently: `You've hit your org's monthly spend limit`.